For a coworking chain's new cost widget, the goal is simple: show Claude spend per location, using the location label that staff put on individual chats and sessions. The first build shows every row without a location.

The Usage and Cost Analytics API returns chat and session tag values in beta (header `analytics-usage-cost-2026-08-24`). Group the request by this dimension, with the tag key in place of `<key>`:

```
tags.claude_apps[<key>]
```

Then read each row's value from `claude_apps`, using the tag key as it's stored.

When no row has a value, make three checks. Confirm that the request really groups by `tags.claude_apps[<key>]`. Confirm that the code looks in `claude_apps` with the stored spelling of the key. Confirm that the tag is allowed on chats and sessions. A few rows with a `null` value are expected even after all three pass.